There are two ways to make Claude Approvals, the GitHub check that shows whose approval a pull request still needs, try a classifier again after it runs out of runs. One is pushing a change to the diff. The other is commenting `@claude approvals rerun`, which carries a risk: all classifier results can be thrown away, passing ones too. These steps apply when the check title names the classifier, for example **repo/change_risk reached its run limit**, or reads **A classifier reached its run limit**.